Overnight, a real-estate research agent built on Claude Managed Agents compiles neighborhood reports with nobody watching. Its developer worries that one run could keep going and spend far more than the report is worth. As a stopgap she wrote a script that tallies usage and ends any run that looks expensive.

A session budget fits this need: it puts a hard dollar cap on a Managed Agents session. The budget's amount is given in cents, so "500" is $5. To cap a report at $5 she sets "500", because "5" would mean five cents.

Session budgets are among the tradeoff levers on Claude Platform, which exchange cost for intelligence, so she should size the cap to the work a report needs. A workspace spend limit serves as the backstop. Details are at https://platform.claude.com/docs/en/managed-agents/budgets.